**Smart Embed, API/Webhook and URI launch compared**

A Zoom Phone integration can connect through one of three surfaces, and the Zoom Phone 5-Minute Preflight Runbook gives each its own check. The runbook belongs to the partner-built Zoom plugin in Anthropic's knowledge-work-plugins repository.

| Surface | Preflight check | Related security control |
|---|---|---|
| Smart Embed | The iframe/script is loaded and an approved domain is configured. | `postMessage` handling enforces a trusted origin. |
| API/Webhook | The access token is valid and the webhook endpoint is reachable. | Webhook signatures are validated with the secret token. |
| URI launch | The endpoint uses a supported scheme and the client is signed in. | The runbook lists no control specific to this surface. |

The runbook's third security control is that OAuth secrets stay server-side only.

Smart Embed and URI launch each have a failure symptom in the runbook's fast decision tree, and the two symptoms lead to different suspects. In the Smart Embed case, the iframe is visible but no events arrive. The runbook attributes this to a missing init sequence or to bad origin filtering. Origin therefore appears twice for Smart Embed: enforcing a trusted origin on `postMessage` is a required control, and faulty origin filtering is one of the two listed explanations for missing events.

In the URI launch case, clicking the URI does nothing. The runbook points to an unsupported platform or client state, or to a wrong scheme. These causes line up with the preflight check for the same surface, which asks for a supported scheme and a signed-in client.